An operations engineer at a ski resort lives in shell scripts. She wants to test whether Claude can produce a slide deck for the morning lift-status briefing, but she assumes she must first set up a full programming environment.

She does not have to. The Agent Skills quickstart for the Claude API, a tutorial that has Claude create a PowerPoint presentation using one of Anthropic's pre-built document abilities, offers two routes. One is a Claude client SDK for the developer's language. The other is `curl` together with `jq`, which fits her habits.

Two more things are expected on either route. She needs a Claude Console account, which she can create or sign in to at platform.claude.com, and she needs basic familiarity with making API requests. The tutorial is designed to take under 10 minutes.